The developer of a lecture-transcript study-notes app wants to know when a long upload starts counting against input capacity. He assumes the Claude API tallies input only after a response finishes, and his queue releases many big transcripts together on that belief.

The accounting begins earlier. For the input tokens per minute (ITPM) rate limit, the Claude API makes an estimate at the beginning of each request. During the request, it adjusts that estimate to reflect the actual number of input tokens used. A transcript therefore counts from the start, and the figure is corrected as the request proceeds.

His queue should treat input as counted at send time. Under the default ITPM limits, `input_tokens` and `cache_creation_input_tokens` count, and `cache_read_input_tokens` do not.